Four tool names divide Canadian rate lookups by type: `get_purchase_rates` refers to purchases, `get_renewal_rates` to renewals, `get_refinance_rates` to refinancing, and `get_heloc_rates` to HELOCs, meaning home equity lines of credit. These four are the tools shown on the Claude marketplace page for Ratehub Mortgage, a plugin that finds and compares mortgage rates in Canada and can be added to Claude.